**Q: I've got a messy text file of PubMed IDs and DOIs and I need a finished bibliography file. With Scholar Sidekick, can the assistant do that from one request, or do I have to walk it through each step?**

One request is enough. Scholar Sidekick, an MCP plugin in the Claude marketplace, lets an assistant chain three tools in a single prompt:

```
resolveIdentifier → formatCitation → exportCitation
```

The listing calls this an end-to-end "raw IDs → exportable bibliography" workflow. The first tool resolves the identifiers into bibliographic metadata, the second formats citations in a CSL style, and the third exports the references to a format such as BibTeX or RIS. All three accept a single identifier or a comma- or newline-separated batch, which is what makes the chain work for a whole list.